**Q: I've been working with the Model Context Protocol for a while. A colleague mentioned that Agent Skills now lives in the same foundation. Did I hear that right, and which foundation is it?**

Your colleague is right. Both the Model Context Protocol and Agent Skills have their home in the Agentic AI Foundation, which sits under the Linux Foundation. Anthropic made the connection in its Oct 22, 2026 announcement that it had donated Agent Skills, describing the foundation as "the same home as the Model Context Protocol." Agent Skills, if you haven't used it, is the open standard that gives agents specialized knowledge and workflows, packaged as folders that each hold a SKILL.md file.